An operations engineer named Dele looks after an agent that sorts maintenance requests for a property company. The agent already records what it does in an open, standard telemetry format, and Dele wants those records sent as they are to the team's monitoring view.

For this, the DeepEval plugin in the Claude marketplace includes the deepeval-otel skill. It exports raw OpenTelemetry traces from an AI application to Confident AI's Observatory. A trace is the record of a run, and spans are the pieces it is made of. The skill is meant to trigger when a user wants to send OpenTelemetry or OTLP traces or spans from applications such as an LLM app, an agent or a RAG pipeline.

With the plugin added to Claude, Dele would ask to send the agent's OpenTelemetry traces to Confident AI's Observatory, which fits that trigger.